A share of over 10% of the market for AI-powered app builders, reached in four months, is one of the results in Anthropic's customer case study of Base44. The period measured ran from June to October 2025. Base44, which is now part of Wix, uses Claude to generate apps from descriptions that non-technical users write in ordinary language.